**Look in the bucket, not the API response**

Evidence that a workspace has started using your storage under Enterprise Frontier Safeguards (in beta) comes from the Amazon S3 bucket itself. Fetching the workspace through the Admin API can't show it, nor can an `active` status. A bucket that already receives another workspace's data can't show it either, and that case calls for a question to your Anthropic account team before real traffic begins. Otherwise, watch for new objects arriving under `safeguards-data/slab/` or `slab/`.